A small company sells two products built on the Claude API from a Claude Console organization: a language-tutoring app and a subtitle generator. Its founder wants to know what each product costs to run. The developer has heard that spend can be labeled with cost codes on projects and wonders whether that applies here.

It doesn't. That labeling feature, project tags, is in beta and is for Claude Enterprise organizations, where a label such as `cost_code` set to `CC-4410` goes on a claude.ai project. A Claude Console organization breaks down cost by workspace, using the Usage and Cost Analytics API. If the tutoring app and the subtitle generator each run in their own workspace, that breakdown gives the founder a cost figure for each product.